Luis has reread the description of his room-search tool five times, and it looks complete to him because he wrote the code. Staff still get odd answers from Claude, which calls the tool through the company's MCP server.

A better test is to try the description against things people are likely to ask Claude, then add a sentence wherever Claude would have to guess. For `find_available_rooms`, three requests expose three gaps:

- "Book me a room for six people." Claude might call `book_room` without a room ID. Add: Use this tool to get a valid room ID before calling book_room.
- "Who booked the boardroom at 2 p.m.?" The tool shows only unbooked rooms. Add: Do not use this tool to see who booked a room.
- "Find me a room with a projector." Add: It returns each room's ID, name, and seat count but no equipment details.